A queued session in a self-hosted environment can be kept off the runners that already failed it. For that situation, admins using Claude Code on the web were given an option named "Retry on any runner" in version 2.1.345. The same release put a message box on the panel of a running subagent; it appears in most new cloud sessions and most new Remote Control sessions, the latter requiring Claude Code v2.1.339 or newer.